A repeated `requires_action` idle event can signal a failed restart in Claude Managed Agents (beta) with async tools. The thread was idle at `requires_action`, the reason used when a call waits on you. The server started to run it again and hit an `exhausted` error from outside a model request, meaning a `session.error` event whose `retry_status` has the type `exhausted`. Because a call still waits on you, the new idle event carries `requires_action` once more, and the thread's scripts stay open.